Before the `ant` CLI can manage agents on your self-hosted Claude Managed Agents Compose stack, it needs the server's address and the key that applications send to that server. Your Claude API key is the wrong one here. Open a terminal that you keep apart from `docker compose up`, go to the `compose` directory, and export both values:

```bash
export ANTHROPIC_BASE_URL=http://127.0.0.1:8400
export ANTHROPIC_API_KEY=$(grep '^CMA_SERVER__API_KEY=' .env | cut -d= -f2)
```

The second line reads the server API key out of `.env`, where its name is `CMA_SERVER__API_KEY`.